**Anthropic's Claude Code financial services webinar: whose best practices, and what's the practical payoff?**

According to Anthropic, the best practices come from major banks, and the company calls them proven. The on-demand webinar, titled "Claude Code in Financial Services: From Analyzing Data to Modernizing Legacy Systems," also offers what Anthropic describes as actionable guidance on two outcomes. One is achieving faster migrations. The other is reducing manual code review overhead, meaning the time and effort that developers spend checking code by hand. Anthropic's technical leaders and its internal finance team present the session.